`phase_started_id` is the field on `workflow_run.phase_ended` that links a phase's end to its start in a Claude Managed Agents (beta) dynamic workflow run. The event also carries `workflow_run_id` and `workflow_run_phase_id`. Phases today run one at a time, in the order of the declared list and each at most once, but the API doesn't promise this. Matching by `phase_started_id` is therefore the correct method, and matching by position is not.